# Skills as a Home for Institutional Knowledge in Claude Code

Most organizations hold rules that everyone is expected to follow, such as standards for security, conventions for design, or requirements for branding. In Claude Code, a skill turns such knowledge into something operational. Four properties make this work: the instructions are explicit, they are kept under version control, they apply broadly, and they are updated in one central place when the policy changes.

**What a skill is.** A skill is a folder that contains a file named `SKILL.md`. The file has two parts with separate jobs. The frontmatter, a short block of fields at the top, states when the skill triggers. The body, everything below it, states what Claude should do.

**What deserves a skill.** Claude Academy's AI-native SDLC playbook (SDLC means software development lifecycle) offers a rule of thumb with two halves. Write a skill for institutional knowledge that has to be applied consistently. Do not write one for components that belong in `CLAUDE.md` or in a prompt.

**What must exist first.** No prerequisite is required. A `CLAUDE.md` file is useful because it keeps the agent's working knowledge in the repo, but a skill does not depend on it, so a repo without one can still adopt a skill. The infrastructure a team does need is organizational: one policy, a named owner for that policy, and a written source of truth, meaning the official text of the policy from which the skill is written.